**Checks before and during the queue drain**

A request body is capped at 1 MiB and its signature is checked before the claude-quickstarts Daytona demo lets the SDK poller drain the self-hosted environment's work queue. During the drain, items with the wrong environment or a wrongly shaped ID are passed over, and a session that already has a started sandbox labelled with its ID gets that sandbox again. This logic sits behind the single route of `daytona_webhook.py`, which is `POST /`.